A journalist writing about fast product launches needs dates: how long did one automation startup take to go from first code to first revenue to public release? For Tasklet, which builds cloud agents on Claude, Anthropic's case study gives three points in 2025. The team started writing Tasklet from scratch in June 2025. By July 2025 it had its first paying customers, and by October 2025 it had launched publicly. One piece of context belongs in the story so that the timeline isn't misread. The code was new, but the team was not: the same people had started building Shortwave, an AI-powered email client, in 2022, and Tasklet grew out of what Shortwave's users were asking for.